Halfway through a long chat with a used-car buying assistant, the shopper asks about a dealer site that the agent is not permitted to visit. The developer's workaround has been to start a fresh session with a wider list and paste in the earlier conversation.

Claude Managed Agents (beta, header `managed-agents-2026-04-01`) lets the existing session change instead. The `allowed_domains` and `blocked_domains` lists, which control the hosts that `web_search` and `web_fetch` can or cannot reach, can be changed mid-session by updating the session's tools. The session has to be idle for the update. The new lists then apply to the rest of the session.

The application waits for `idle` and updates the session's tools with the dealer's hostname added to `allowed_domains`. Each tool has its own list, so a site needed for both searching and fetching goes on both entries. The API validates the supplied `tools` on that update.